**`TaskUpdate` in the TypeScript Agent SDK**

`TaskUpdate` patches one task, selected by the required `taskId`. Every other field is optional. `status` accepts four values, and `"deleted"` removes the task.

```typescript
type TaskUpdateInput = {
  taskId: string;
  status?: "pending" | "in_progress" | "completed" | "deleted";
  subject?: string;
  description?: string;
  activeForm?: string;
  addBlocks?: string[];
  addBlockedBy?: string[];
  owner?: string;
  metadata?: Record<string, unknown>;
};
```

From SDK v0.3.268, default availability covers only Claude Opus 4.7, Claude Sonnet 4.6, Claude Haiku 4.5 and earlier models, and other models require an opt-in.